`connector` and `all_connectors` grants are RBAC Role Permissions in the Claude API whose resource is one connector or all connectors. Their `action` can come from three groups: a tool-access action (`use` or `always_allow`), the scope action (`grant`), or an authentication-method action (`interactive` or `managed`). These grants are listed by the beta List RBAC Role Permissions endpoint, which belongs to the RBAC Roles API and is available to Claude Enterprise organizations only.